A trial of self-hosted Claude Managed Agents on `localhost` or a loopback address can use plain `http` for the console address that alert emails link to. Once the console moves to any other host, the address must switch to `https`. It also can't have a path, so `https://cma.example.com/admin` doesn't qualify while `https://cma.example.com` does. These format rules apply to `console.url`, whose environment variable is `CMA_CONSOLE__URL`.